**Feasibility review: four automation requests for Claude Tag in Slack**

An IT team at a logistics firm listed what it hoped to script with the Claude Tag API, a beta for Claude Enterprise organizations only. Two terms decide most of the answers. The organization *owns* a Slack workspace and its channels while the connection that an organization owner made in claude.ai is active. A workspace or channel is *set up* once Claude Tag holds a settings record for it, and until then it has no ID in the API and appears in none of its lists.

**Request 1: export every channel in the workspace.** Not possible from this API alone. Its lists return set-up channels only, so the full inventory has to come from Slack.

**Request 2: prepare channels without anyone clicking.** Feasible. Set Up Slack Channel does this, and it needs both Slack's workspace ID and Slack's channel ID. The manual alternatives are setup by a person in claude.ai and Claude's first use in the channel, typically after a person adds Claude to it in Slack.

**Request 3: manage all 260 workspaces of the Enterprise Grid on day one.** Partly feasible. Shortly after an owner connects a Grid, up to 200 of its workspaces are set up. Looking up one of the others by its Slack ID gives `404`. An owned workspace gains its record when Claude is first used in it, or when the team sends its first Set Up Slack Channel request for a channel there. No other endpoint sets up a workspace.

**Request 4: delete a retired workspace by script.** Not possible. The API offers no endpoint that removes a workspace.